**Slow lookups that wait for the reply to finish**

Carlos runs a warehouse assistant on `claude-sonnet-5-6` with a slow stock lookup. His logs show that the lookup starts only after the whole reply has streamed.

That is the default of the beta tool runner, `anthropic.beta.messages.toolRunner()`, in the Anthropic TypeScript SDK: it runs a reply's tools after his loop body for that reply ends. Setting `runToolsEagerly: true` together with `stream: true` starts each tool as soon as the model finishes writing its call.

```ts
const runner = anthropic.beta.messages.toolRunner({
  model: 'claude-sonnet-5-6',
  max_tokens: 1000,
  messages: [{ role: 'user', content: 'Check stock and reorder if low.' }],
  tools: [checkStock, placeOrder],
  stream: true,
  runToolsEagerly: true,
});
```

A tool that has started runs to the end, even if the reply is cut short or Carlos replaces the history. The model then never gets the result and may ask for the same call again. Calls that aren't safe to run twice, such as `placeOrder`, should be held with `runner.deferToolCall()`.